Two engineers starting a company disagree about architecture: one wants to build a conventional product and add AI later, while the other wants every feature to depend on the model from day one. Advolve, a digital marketing automation company that runs on Claude, took the second route. Co-founder João Sobreira explained the reasoning: "Our company is AI-native, so we built our entire system around having a trustworthy AI to handle all of the features we had in mind." Advolve's team had recognized that traditional digital marketing workflows, spread across multiple platforms, creative assets and data streams, called for a fundamentally new approach. In Sobreira's account, a trustworthy AI was the foundation that the rest of Advolve's system was designed around.